**Which actions flip Access Transparency on? I thought it was one organization-wide switch.**

It's per workspace, and it's permanent once on. Access Transparency records Anthropic personnel access to the data it covers. The triggers vary by platform:

- **Claude Platform on AWS:** turning on Enterprise Frontier Safeguards (EFS, in beta) for the workspace, or attaching a customer-managed key to it.
- **Claude Platform, or Claude Models on Google Cloud (Anthropic managed):** either of those, or turning off Anthropic Human Review for that workspace.

On any of these platforms, a company that offers EFS to its customers gets different Access Transparency rules, but only in the organization that carries the customers' traffic.